# Runbook: ending a user's access to the Claude apps gateway

The Claude apps gateway is the self-hosted service, included in the `claude` binary, that signs developers in through the corporate identity provider (IdP). Use this runbook when someone leaves a team or a session has to be closed.

**1. List where the person is signed in.** The Claude Code CLI and Claude Desktop each have their own sign-in, so one developer may hold both. Claude Desktop uses the gateway's IdP with the same browser SSO step, pulls its configuration from the gateway, and is bound by the same per-group model access rules as the CLI.

**2. Disable the user in the IdP.** The cutoff is delayed. Provided the IdP refuses the disabled user's next refresh, a session signed in through `/login` expires within `ttl_hours`.

**3. Run `/logout` on machines you can reach.** The command removes the gateway credential from that machine. With the gateway server in the `claude` binary, that is all it does, because this server advertises no `revocation_endpoint`, the address a client would call to end a session on the server.

**4. Force sessions out if waiting is unacceptable.** The server-side method is JWT secret rotation.

**Gateways that do advertise revocation.** If a gateway's discovery document lists a `revocation_endpoint` that shares the gateway URL's scheme, host and port, `/logout` also sends the stored tokens there so the gateway can end the session. The developer's machine needs Claude Code v2.1.275 or later. Delivery is best effort: the local sign-out finishes even when the endpoint never answers.